The authentication history page in the Claude Console, at `platform.claude.com/keys/workload-identity?tab=history`, shows why a Workload Identity Federation exchange was denied. Open it when an Azure workload's Microsoft Entra token is refused with the opaque `401` `authentication_error` response, whose message is just `Authentication failed`. Once you have the deny reason, decode the Entra token. Compare its claims against the four most common Azure-side causes: an issuer mismatch, a token lifetime above the issuer's limit, an audience mismatch, and a claim name mismatch.